**Getting a payroll recap as a file, Notion page or Canva Doc**

Some owners would rather keep their payroll recap in Notion, Canva or a plain file than view it as an HTML page. The content stays the same across formats. A Canva Doc is a fresh, date-named design each time, with tables rewritten as lists; a Notion page goes to a named destination and never overwrites; DOCX and markdown files are also available. Without a Notion or Canva connection, the owner receives the HTML visual artifact and is told the missing connection is why. These delivery rules belong to the plan-payroll skill in Anthropic's Small Business plugin.